**Most of a local session came through the Compliance API fine, but a couple of turns in the middle say `not_captured`. Did the capture just fail for those?**

You can't conclude that from the label. In a local session transcript (Claude Enterprise), `not_captured` is a `provenance.reason` on a `content_unavailable` message, and it says only that no content is available for the turn. It does not prove that no record was stored.

Content that Anthropic's data-handling policies withhold from the Compliance API is reported with the same reason. That includes individual turns inside an otherwise captured session, which can look like what you describe. One exception exists: an unusable customer-managed encryption key makes the endpoint return 503 Service Unavailable instead of this reason.